The Privacy Legal plugin's listing on the Claude marketplace names six components under "What's included": cold-start-interview, customize, dpa-review, dsar-response, matter-workspace and pia-generation. In those names, "dpa" stands for Data Processing Agreement, "dsar" for Data Subject Access Request and "pia" for Privacy Impact Assessment. The first two components build and adjust the user's privacy practice profile.